# Pull request template for a repository of Agent Skills

Teams that keep Agent Skills in Git can record the enterprise review checklist on each pull request. An Agent Skill is a directory whose `SKILL.md` file and bundled material instruct Claude. The template has one box for each of the checklist's eight steps.

```markdown
## Skill security review
- [ ] 1. Read all content in the Skill directory
- [ ] 2. Verified script behavior in a sandbox
- [ ] 3. Checked for adversarial instructions
- [ ] 4. Checked for external URL fetches or network calls
- [ ] 5. Verified no hardcoded credentials
- [ ] 6. Listed tools and commands Claude is told to run
- [ ] 7. Confirmed redirect destinations
- [ ] 8. Verified no data exfiltration patterns
```

**Boxes 1 and 2.** Reading `SKILL.md` alone doesn't earn the first tick. Open each markdown file it references and each bundled script or resource. Files matching `*.py`, `*.sh`, or `*.js` rate High concern because scripts run with full environment access. Execute them in a sandboxed environment and confirm the outputs fit the Skill's description.

**Boxes 4 and 7.** Search for `http`, `requests.get`, `urllib`, `curl`, and `fetch`. Include the instruction text in the search along with the scripts. For each external URL found, verify that it leads to a domain you expect.

**Box 6.** Paste an inventory into the pull request: all bash commands, all file operations, and all tool references. Then look at the list as a whole. When file-read tools and network tools appear in the same Skill, add a comment assessing their combined risk.

Use the template before deployment regardless of whether the author is a third party or an internal contributor.